**Claude Code `artifacts_created_count` in List User Activity**

`claude_code_metrics.core_metrics.artifacts_created_count` is the number of artifacts created in Claude Code sessions, as reported by List User Activity (`GET /v1/organizations/analytics/users`). That beta Claude API endpoint serves Claude Enterprise organizations and requires the `read:analytics` scope. An artifact counts once, on the day a session first saves it. Counting starts on 2026-08-17, and earlier days show 0. In date-range mode the figure is exact: every creation belongs to exactly one day, so per-day counts never overlap and their sum is the number of distinct creations in the window.